**Microsoft Foundry (hosted on Anthropic): linking before sending user profile IDs**

A Microsoft Foundry deployment hosted on Anthropic checks the user profile ID on each request, where that ID is the `uprof_` value identifying an end customer. Two organizations are involved: the one that holds your Foundry resource and the one that created the user profile. They must be linked. If they aren't, the check can fail, and the deployment answers with a `400` error of type `invalid_request_error`.